# Questions and answers: how download entries become text for Claude

In the browser use tool (`browser_toolset_20260801`, Messages API), an application reports downloads as `state_changes` entries in a tool result's `browser_state` block. These answers cover what the API does with them.

**What does Claude read?** Each entry becomes one line, kept in the order sent. A completed download reads like this:

```text
Download completed with download_id: dl-1, URL: "https://example.com/pricing/price-list.csv". Saved to "/home/user/downloads/price-list.csv". Size: 48213 bytes.
```

Your own result text doesn't need to describe the download.

**Where do the lines go?** They follow the result's text after a blank line and precede any `Tab Context` footer, the API's summary of open tabs. All member results carry them, `zoom` and tab-management results included. A result without a `text` block receives the lines as a new text block, and the footer then follows as it would on any result with text.

**Who adds the quotation marks?** The API does. It wraps `url`, `path` and `error` in double quotes and escapes embedded double quotes and backslashes, so send these values without pre-escaping them.

**Which values are valid?** `download_id` must be non-empty and `size_bytes` a non-negative integer. `download_id`, `url`, `path` and `error` may each reach 4,096 characters and must be free of control characters and Unicode line or paragraph separators. An entry includes no fields beyond those that its `type` declares.

**Is a valid URL safe to pass along?** Not automatically. A download's `url` originates with the remote server, and redirects frequently leave signed credentials in its query string. Strip the parameters that you don't want in Claude's context, and sanitize the value both before reporting it and before building a filesystem path from it.